Hannah, a front-end developer, likes letting tool makers receive her crash and usage data. At her new job she signs in to Claude Code through the company's Claude apps gateway, and she spends a lunch break searching her settings for the switch that would let her ratings and error data reach Anthropic again.

No such switch exists. On a signed-in Claude apps gateway session, Claude Code has three kinds of traffic to Anthropic disabled: usage analytics, error reporting, and the ratings from session quality surveys (the "How is Claude doing this session?" prompt). The gateway credential itself disables them, and no setting re-enables them. Editing `settings.json` or removing opt-out variables such as `DISABLE_TELEMETRY` and `DISABLE_ERROR_REPORTING` therefore does not bring these flows back while Hannah is signed in through the gateway.